**A Claude plugin for surveys, feedback forms, applications and registrations**

Surveys, feedback forms, applications and registrations all consist of questions put to respondents, and one Claude marketplace listing names exactly these four as what its plugin suits. The listing belongs to Tally, a plugin for creating Tally forms faster with AI. The judgment that it fits these four form types is the listing's own description of the product.